**Letting an agent query your backend without holding its key**

A support agent built on Claude Managed Agents (beta) has to see order data, yet it does not have to hold a shell or a secret to do so. Your own application can keep the key and perform the lookup, confirming first that the ticket's sender owns the order and restricting what the lookup reaches. Since such a call reads only and is checked by your code, `always_allow` is acceptable. The mechanism is a custom tool, an entry in the `tools` array, written here in Python:

```python
{
    "type": "custom",
    "name": "lookup_order",
    "description": "Look up one order by its ID. Returns the status, the items, and the delivery date.",
    "input_schema": {
        "type": "object",
        "properties": {"order_id": {"type": "string"}},
        "required": ["order_id"],
    },
}
```